Two colleagues from different companies meet at a conference and both want IDC's market research available inside their AI assistant. One works at a firm that already has IDC Quanta, IDC's AI-powered technology intelligence platform, and uses Claude. The other's employer does not have Quanta. Their next steps differ. As Anthropic's October 28, 2026 article on IDC explains, IDC Quanta customers who use Claude can add the IDC Quanta connector from within Claude, so the first colleague starts in Claude itself. The connector is what lets Claude answer questions using IDC's forecasts and data. Everyone else, including the second colleague, can contact IDC or book a demo. For information on Claude for Enterprise, the article points to anthropic.com/enterprise.